# Four Protocol Errors from the Zoom MCP Server

The Zoom plugin, a partner-built Claude plugin in the anthropics/knowledge-work-plugins repository, includes a `zoom-mcp` skill with an error-codes reference for the Zoom MCP (Model Context Protocol) server. That reference divides failures by origin. An error may come from the MCP protocol layer, or it may come from the Zoom API-style behavior that sits behind a tool call. The four entries below belong to the first group.

Two of them share the code `-32001`, so the message text decides the diagnosis. `Access token is required` means that no Authorization header was sent, because the connector bundled with the plugin has no token. The remedy is to set the environment variable and then either restart Claude Code or re-enable the plugin:

```bash
export ZOOM_MCP_ACCESS_TOKEN="your_zoom_user_oauth_access_token"
```

`Invalid access token` describes a different situation. The token has expired, has been revoked, is malformed, or lacks required scopes, which are the named permissions attached to it. The reference advises refreshing the token and verifying the MCP-specific scopes.

Code `-32602` carries the message `Can not found tool: ... in this MCP Server`. Either the tool name is wrong or the call went to the wrong MCP server surface. Running `tools/list` again shows the current live tool names for that endpoint, and those are the names to use.

The last entry, `-32603` with the message `Call handle error`, has two listed causes: a required parameter was left out, or call handling failed on the server side. The recommended response is to compare the required arguments with the live schema and retry the call.